A role-level Mobile app restriction on a Claude Enterprise plan, which blocks Claude Mobile apps and mobile browsers for people holding a custom role, can be removed by anyone who can manage roles. That includes a restriction that applies to the person removing it. These changes are recorded in the organization's audit logs and in the Compliance API.